A manual run executes a scheduled deployment outside its cron schedule in Claude Managed Agents (beta). Calling the `run` endpoint creates a session immediately and writes a deployment run, the record of one attempt to start a session, with `trigger_context.type: "manual"`. The Python SDK form is:

```python
run = client.beta.deployments.run(deployment.id)
```

Pausing does not block this call, since manual runs remain allowed on a paused deployment. Their purpose is testing: a developer can try the deployment before committing to the schedule.